A rehearsal left clutter behind at a concert-venue software firm. The team practiced connecting a Google Cloud bucket in the Claude Console, never selected it for a workspace, and now wants the leftover row gone without writing any code.

The row is a storage destination, the Console's name for Anthropic's record of a bucket used for customer-owned storage in Enterprise Frontier Safeguards (beta). One that shows **Needs setup** or **Ready** can be removed: under **Storage destinations**, open its row menu and select **Delete**.

Only the record goes away. The bucket and Anthropic's grants stay in the Google Cloud project. Timing matters as well, because once a workspace is saved or created with the bucket selected, the storage destination can no longer be deleted.